What happens to the data when an application uploads a custom Agent Skill to the Claude API and has Claude run it in the code execution container? The Skill's definition is retained, and so is the execution data, both according to Anthropic's standard data retention policy. An organization's arrangement to the contrary does not change this, because Agent Skills are not covered by Zero Data Retention (ZDR).